When a Claude Enterprise MCP tunnel needs a certificate authority (CA) that you make for it alone, two files are required: `ca.crt` and `ca.key`. Start in a new directory with nothing in it. One OpenSSL 3 command, run in bash or zsh under `umask 077`, produces both, with the common name `MCP Tunnel CA` and `pathlen:0`. This is the first step of the "Your own CA" option.

```bash
(umask 077; openssl req -x509 -newkey ec -pkeyopt ec_paramgen_curve:secp384r1 \
  -pkeyopt ec_param_enc:named_curve -nodes -sha384 -days 1825 -keyout ca.key -out ca.crt \
  -config <(printf '%s\n' '[req]' prompt=no distinguished_name=dn x509_extensions=ca \
    '[dn]' 'CN=MCP Tunnel CA' '[ca]' basicConstraints=critical,CA:TRUE,pathlen:0 \
    keyUsage=critical,keyCertSign,cRLSign subjectKeyIdentifier=hash))
```